**Q: What counts as an "organization-managed" plugin in Claude? Is that the same as what my teammates send me?**

These are separate things. On Team and Enterprise plans, organization-managed plugins are the ones an owner distributes across the organization through plugin marketplaces, or approves after a user publishes them to the organization library. A plugin that a colleague shares with you directly appears under Shared with you instead.

Organization-managed plugins mostly work like any other plugin, but you can't edit them, which keeps shared tooling consistent across your team. Some may be installed by default or required for you. The ones that are simply available appear on the Discover tab in Customize > Plugins, and you can add them yourself.